`bedrock.MantleClientConfig` holds the settings, such as `AWSRegion`, that Go code passes to `bedrock.NewMantleClient` to get a client for Claude in Amazon Bedrock (`bedrock-mantle`). The constructor returns a client and an error. Install the package with `go get github.com/anthropics/anthropic-sdk-go/v2/bedrock`. Messages go out through `client.Messages.New`, and `block.AsAny().(anthropic.TextBlock)` picks out text blocks.

```go
client, err := bedrock.NewMantleClient(
	context.Background(),
	bedrock.MantleClientConfig{AWSRegion: "us-east-1"},
)
if err != nil {
	panic(err)
}

message, err := client.Messages.New(context.Background(), anthropic.MessageNewParams{
	Model:     "anthropic.claude-opus-5-5",
	MaxTokens: 1024,
	Messages: []anthropic.MessageParam{
		anthropic.NewUserMessage(anthropic.NewTextBlock("Hello, Claude")),
	},
})
if err != nil {
	panic(err)
}

for _, block := range message.Content {
	if textBlock, ok := block.AsAny().(anthropic.TextBlock); ok {
		fmt.Println(textBlock.Text)
		break
	}
}
```